The run lifetime of a dynamic workflow in Claude Managed Agents (beta) defaults to 24 hours. A workflow run, the multi-thread job an agent starts for work with many pieces, ends with `result.error.type: "timeout_error"` if it outlives that lifetime. The agent can assign a shorter lifetime to a run, while client code can't set it at all. Pausing is not a dependable way to gain time, since a pause might not stop the lifetime from passing.